**Looking for the switch that turns reasoning on**

A developer of a rail-journey planner wants Claude Sonnet 5 to work carefully through itineraries with several connections. He spends an afternoon hunting for something to enable, and pads his prompts with pleas to slow down.

Nothing needs enabling. Adaptive thinking, the mode in which the model decides for itself how much to think, is on by default on Claude Sonnet 5. The control he does have is the `effort` parameter, which steers how deep that thinking goes. On the Claude API and in Claude Code, `effort` defaults to `high` for Claude Sonnet 5, so his itinerary requests already run at that level.

A level can be chosen per workload. He can leave multi-leg planning at `high` and set a different `effort` for simple jobs such as rewording a platform-change notice.